A project manager at a university press built his onboarding calendar around the date when colleagues' personal Claude accounts would move into the organization. The date now differs from his notes, and none of the administrators changed it.

The Compliance API activity feed explains such a shift. The move is part of a domain claim, which covers personal accounts on verified domains, and a changed date has its own activity type:

```
GET /v1/compliance/activities?activity_types[]=domain_claim_deadline_updated
```

The `domain_claim_deadline_updated` activity (DomainClaimDeadlineUpdated) records that the migration deadline of a pending domain claim was moved to a later or an earlier date by Anthropic staff or an automated process. Its `action` field is "extended" (later), "shortened" (earlier) or "unspecified". He compares `previous_deadline_at` with `deadline_at` to update the calendar, and `domain_claim_id` names the claim.